Camille designs the toolbar for a Windows webinar tool. It has three indicators: the state of automatic transcription, whether captions are on, and which language is being spoken. Her developer asks what should trigger each update.

Three callbacks in `IClosedCaptionControllerEvent`, the caption event interface of the Zoom Windows Meeting SDK, match those indicators. The Zoom plugin's Windows captions guide declares them this way:

```cpp
virtual void onLiveTranscriptionStatus(
    ZOOMSDK::SDKLiveTranscriptionStatus status
) override;

virtual void onCaptionStatusChanged(bool bEnabled) override;

virtual void onSpokenLanguageChanged(
    ZOOMSDK::ILiveTranscriptionLanguage* spokenLanguage
) override;
```

`onLiveTranscriptionStatus` is called when live transcription status changes; the guide's implementation handles values including `SDK_LiveTranscription_Status_Start` and `SDK_LiveTranscription_Status_Stop`. `onCaptionStatusChanged` is called when the caption enable status changes, and it passes a boolean. `onSpokenLanguageChanged` is called when the spoken language changes, with an `ILiveTranscriptionLanguage*` argument. The developer can tie one indicator to each override.